**Design note: Claude Code keys whose meaning depends on context**

Some keys in a Claude Code interactive session do different jobs depending on what is open. Three cases are worth learning.

**`Ctrl+T`.** Inside the `/theme` picker menu, this key toggles syntax highlighting, which controls whether code in Claude's responses uses syntax coloring. That function exists only within the picker. As a general control, `Ctrl+T` shows or hides Claude's task checklist in the status area, so anyone who wants to change code coloring has to open `/theme` first.

**`?`.** At the prompt, the result depends on the input. On an empty input, `?` toggles the shortcut help panel. With text already present, it inserts a question mark. In the transcript viewer, the detailed conversation view toggled with `Ctrl+O`, `?` toggles the keyboard shortcut help panel, and this requires fullscreen rendering. The same requirement applies to the viewer's `{` and `}` keys, which jump to the previous or next user prompt in the manner of vim paragraph motion.

**`Ctrl+E`.** While you edit a prompt, it moves the cursor to the end of the current line. In the transcript viewer, it toggles showing all content, and it does so only in the classic renderer, not in fullscreen rendering. The viewer binding can be changed through `transcript:toggleShowAll`.

In the viewer, then, the renderer matters as well as the screen: `?`, `{` and `}` need fullscreen rendering, and `Ctrl+E` needs the classic renderer. Running `/tui` with no argument reports the active one.